**A guided look at five Claude products**

Claude Code, Claude Tag, Claude Design, Claude for Microsoft 365, and Claude in Chrome are all introduced together in one tour on Claude Academy. A learner reaches that tour at the end of a course, where it sits beside use cases that apply Claude to the tasks of common roles. The course that finishes this way is Claude 101.